A controller at a company that holds crypto assets works in Claude Code and wants help with on-chain bookkeeping in TRES Finance (tres.finance). The tool for this is the TRES Finance plugin, the official TRES Finance plugin for Claude Code. It covers blockchain accounting workflows, ledger management and transaction analysis.

The controller should check where the plugin comes from. It is listed in Anthropic's GitHub repository anthropics/claude-plugins-community, a read-only mirror of the community plugin marketplace. That repository is deprecated and will be archived and then deleted. Its README tells users to find plugins at claude.ai/plugins instead, and warns that plugins installed from the old marketplace may stop loading, so they should be installed again from claude.ai/plugins.